There is no need to paste saved notes back into the conversation once an agent's history has been summarized on the Claude API. Consider an agent that stored a rule about leaving the payments folder alone. With the memory tool in the tools list, the system prompt carries API-added text directing Claude to check its memory folder before anything else. Claude can then send a `view` command for the note, and your code hands back the rule. That direction survives because compaction, the summarizing step, touches older messages and never the system prompt.